**Design note: `ant` CLI or Python SDK for workspace provisioning with a customer-managed key**

The proposal was a shell-only script that provisions workspaces through the Claude Admin API, the API that administers an Anthropic organization. Each new workspace is to use a customer-managed encryption key (CMEK), represented in the API as an external key. This note checks each step against the `ant` CLI and the Python SDK (releases from August 26, 2026 on).

**Confirm the organization.** Either tool works. `ant beta:organization retrieve` and `client.beta.organization.retrieve()` both issue `GET /v1/organizations/me`.

**Create the workspace.** Either tool works here too. The resource at `/v1/organizations/workspaces` has the commands `ant beta:organization:workspaces create|list|update|archive`. The Python accessor `client.beta.organization.workspaces` has those four methods plus `retrieve`.

**Register and check the key.** This step decides the question. External keys live at `/v1/organizations/external_keys`, and Python reaches them through `client.beta.organization.external_keys`, with `create` and `validate`. No `ant` command is listed for this resource.

**Attach the key.** Neither external-key method performs the attachment. It is an update to the workspace that carries the key's `ekey_` ID:

```python
client.beta.organization.workspaces.update(
    "<workspace-id>",
    external_key_id="ekey_...",
)
```

**Decision.** The script will be written in Python, so that one client covers all four steps. A raw HTTP version against the REST paths is the alternative; with curl, every request also needs an `anthropic-version` header, for example `2026-10-21`. Operators can still use `ant beta:organization:workspaces list` for spot checks, remembering that `--limit` caps the results on that list.